Re-running failures at higher effort is a Claude Platform cost lever with no quality cost in Anthropic's tests. Only the tasks that fail get another try at a higher effort level. Compared with running every task at `high` effort, this cost about 40% less, and the pass rate was the same or slightly better. The price is paid in latency, since each failing task needs a second attempt.